Six tasks have their own slash command in one Claude marketplace plugin. Checking the hosted connection is `/connection-check`, researching currency history is `/currency-context`, and building a sourced brief is `/macro-brief`. Routing a research question is `/macro-research`, viewing a foreign exchange pair is `/pair-brief`, and reviewing scheduled releases is `/release-context`. The plugin that supplies this set of six is FXMacroData.